An engineering lead named Elena is reviewing her team's Claude agent, which works well in demos and falls apart whenever a step returns something unexpected. A small mistake early in a run goes unnoticed until the final output is wrong, and someone has to restart the job.

She can ask the team to build in environment inspection, which means letting Claude observe the results of its actions as it works. Inspection steps help Claude catch errors early and ensure that the final output meets expectations. Agents built this way are more reliable and self-correcting, and they can handle unexpected results gracefully.

The team has several concrete forms to draw on. Computer use tools return screenshots automatically after each action, Claude can read a file before modifying it, and the system prompt can spell out checks such as confirming file sizes and formats before an upload.